A high school chemistry teacher, Mr. Okafor, wants a small web page where students can practice balancing equations, reachable by a link. He has never put software online. His colleague in the math department already has quiz code in a GitLab repository and wants it live too.

The Control Plane plugin for Claude, listed on the Claude marketplace, offers a path for each of them. Its listing says that a user describes an app, and Claude writes it, builds it, and deploys it to a live HTTPS URL. Mr. Okafor would therefore explain what he wants and end up with a web address to share. For existing code, the listing says Claude can instead build an app from the user's GitHub or GitLab repository, which fits his colleague's case.